**Decision record: search model and effort together with a staircase walk**

**Status:** accepted.

**Problem.** Our Claude API ticket-routing service must get cheaper at equal or better eval quality. We need a way to choose a model tier and an effort level.

**Options rejected.**

- *Pick a model at default effort, then tune effort.* This cannot see the cell where a stronger model runs at lower effort, which is frequently the cheapest one.
- *Run every combination.* A full factorial grid does find that cell, but we would pay for all the others, most of them in the expensive corner.

**Decision.** We treat model × effort as one surface. Tiers form the rows in order of capability, and effort notches form the columns from low to high. Before the first run we register a quality floor, the minimum acceptable eval score. Cells that clear it form an upper-right region, and the cheapest acceptable cell lies near that region's lower-left boundary. A monotone walk starting at the top-left corner traces the boundary.

**Stated assumption.** At fixed effort, quality rises with model tier. The walk depends on this. Where it does not hold for our workload, the walk prunes the wrong cells, and catching that is part of the job of the registered confirm, the verification step committed to in advance.

**Consequences.** We evaluate roughly tiers plus notches cells, where a sweep needs tiers times notches, and the ones we skip are the costly ones. The dollar saving may be small if our eval is cheap: one measured program ran its entire grid for about $20 all-in. In that case the main benefit is a procedure we can pre-register.